`SCHEMA.md`, found at `shared/evals/report/SCHEMA.md` in the claude-api skill, serves two purposes for evals of Claude apps. It defines the fields to consult when results land in a nonstandard shape; writing a custom adapter, however, is a feature of the full viewer (`build-report.mjs`) only. Its part titled "Pages beyond `report.html`" governs extra pages, such as a chart, an on-page diff or a dashboard. An extra page is built when the user asks for it, is not offered unprompted, and sits beside the main deliverable without replacing it.